**Q: We already have spreadsheet and whiteboard apps at work. I'm curious why Anthropic bothered building Claude Whiteboards, Claude Sheets, and Claude Data inside Claude at all.**

Anthropic's explanation, given at the November 10, 2026 launch, centers on what happened after Claude produced something. Working with Claude on a project often meant moving the output to another tool or program, and there Claude had no live access to follow progress and changes. With Claude Whiteboards, Claude Sheets, and Claude Data, your documents, boards, sheets, and dashboards can stay in Claude, where your team has access to keep editing them together. Other apps still have a role: when you're ready, you can bring the outputs directly into tools from Anthropic's partners and continue working there.